**Tracing one Claude API call through a gateway, hop by hop**

Follow a single request from an app, through a company gateway, to Claude Sonnet 5.5, a model with preserved thinking. On such models, edits to earlier history can invalidate later thinking, and the request can then fail the prefix check with a 400 error.

**Hop 1, app to gateway.** The request has an `anthropic-beta` header, a `thinking.block_binding` setting, and this message after the newest user message:

```json
{
  "role": "system",
  "content": "Plan mode is off. You can edit files."
}
```

**Hop 2, gateway to the Claude API.** The header and the setting go out exactly as the app wrote them. The system message keeps its slot in `messages`. A gateway that lifts its text into the top-level `system` field spoils the thinking the conversation already contains.

**Hop 3, response back to the app.** Some thinking blocks have no visible text. The gateway returns them anyway, along with the `input_transformations` array, because the app has to send each assistant turn's whole `content` array back on the next request.

**Alternate hop 3, a 400 error.** Suppose the gateway did rewrite something. To the API, that rewrite altered the app's history, and the app's developers may be unable to see the edit or undo it. The gateway passes the 400 error on instead of masking it.

**Alternate hop 4, recovery.** If the gateway gets the call through on the app's behalf, it tells the app that a recovery took place. The app's history still holds the change, and its developers need to know that.